Food logging, coaching notes and analysis each have their own named tools in one Claude plugin. The food log is handled by `food_log_entry`, `food_log_get`, `food_log_update` and `food_log_delete`. Coaching notes use `coaching_note_create`, `coaching_note_get` and `coaching_note_delete`. Analysis is represented by `analyze_pattern` and `analyze_dose_response`. These nine tools belong to athletedata, which is listed in the Claude marketplace on claude.com.